**`meta publish` (QuickDesign CLI)**

`meta publish` is the QuickDesign CLI command that publishes designs as Meta ads. It takes an ad account, a page and a design through `--account`, `--page` and `--design`, plus an optional `--wait`. The ads it creates are in the PAUSED state. A companion command, `publish-status <jobId>`, polls a publish job.

```
quickdesign meta publish --account … --page … --design … [--wait]
quickdesign meta publish-status <jobId>
```